Dev's team is reformulating a medicine that is already approved. They can't tell whether to file it as a generic or by the route for modified products, and they want the FDA's own guidance on choosing.

The clinical-trial-protocol skill in Anthropic's anthropics/healthcare repository includes that document. Its drug/biologics resource table has an entry named "505(b)(2) vs ANDA", marked for pathway selection: FDA guidance on determining whether to submit an ANDA or a 505(b)(2) application.

The table groups FDA resources by the IND (Investigational New Drug) process and four application pathways: NDA (New Drug Application), ANDA (for generic applications), 505(b)(2) and BLA (Biologics License Application). The comparison guidance is listed under the 505(b)(2) pathway, next to the 505(b)(2) guidance and a detailed overview. The skill states that its output is not medical, legal or regulatory advice.